**How to get ready to use Euromonitor Passport in Claude**

Euromonitor International's global market intelligence is available inside Claude through Euromonitor Passport, a connector found in the plugins area of the Claude marketplace. One requirement applies to everyone, and a second applies only in some organizations.

**Step 1: Confirm that your subscription is active.** The connector requires an active Euromonitor Passport subscription.

**Step 2: Check what the subscription covers.** Write down the industries and geographies you plan to ask about, and compare that list with your subscription. The subscription has to cover the industries and geographies that you intend to query, so being a subscriber is only part of the requirement.

**Step 3: Find out whether administrator approval is needed.** If your organization's policies require it, your Claude workspace administrator must approve enabling the connector. This condition depends on those policies, so it does not apply to every user.

**Step 4: Add the connector.** The marketplace listing for Euromonitor Passport has an "Add to Claude" link, which opens in a new tab.

**Step 5: Note the tool names.** The connector supplies two tools, `passport_ai_suggested_questions` and `passport_ai_summary`.

**Step 6: Plan to check citations.** The listing states that each response carries traceable citations to Passport sources. Follow them back to the underlying Passport source and validate a figure before you use it.